Linear's 10-second ack rule applies to any bridge serving Linear's Agent Platform, including the Linear × Claude Managed Agents quickstart in anthropics/claude-quickstarts. The bridge must post some `agentActivity` within 10 seconds of receiving the `AgentSessionEvent`, or Linear marks the session failed. A thought activity is enough:

```
{type: "thought"}
```

The quickstart's skill.md says to post it before creating the Managed Agents session.